A game modder works in a folder tree full of long, similar names, and he keeps mistyping them when he asks for changes. Later, during a batch of small renames, he also grows tired of approving every edit.

Two keystrokes in Claude Code 0.2.47 covered these complaints. Claude Code is Anthropic's agentic coding tool that runs in the terminal. Pressing Tab auto-completed file and folder names, so he could type the start of a name and let the tool finish it. Pressing Shift + Tab toggled auto-accept for file edits, a mode in which Claude's edits to files are accepted automatically. Because it was a toggle, the same Shift + Tab press switched auto-accept on for the batch of renames and off again afterward.